**Claude for Slack (re-approving the app)**

Claude for Slack, at claude.com/claude-for-slack, is where a Slack workspace admin re-approves the Claude app that Claude Tag uses. Re-approval grants the app its current permission set, carries existing settings over, and changes nothing else. It resolves most Slack app permission errors in Claude Tag, since most of them arise when Claude needs a Slack permission that was not part of the app at the time the workspace approved it.